Turning off the MCP connector, the Claude Managed Agents (beta) feature for connecting agents to Model Context Protocol (MCP) servers, does not end existing sessions. They continue, but without their MCP tools. At the start of each turn, such a session emits one `mcp_connection_failed_error` for each MCP server. Organization admins control this setting in the Claude Console, and it is not available on Amazon Bedrock.